A code migration dashboard shows a checklist of stages, keyed by title, and ticks one as "succeeded" when it closes. One job had two stages both titled "Review", which merged into a single row, and another showed ticks although the job failed.

These stages are phases of a workflow run in Claude Managed Agents dynamic workflows (beta, header `managed-agents-2026-04-01`). Phase names aren't guaranteed unique, so rows should be keyed by each phase's `id`. To pair a `workflow_run.phase_ended` event with the start that it closes, the client uses the event's `phase_started_id` field; position in the list is unreliable for this.

The ticks need a different meaning too. Phase events tell the client which phase is open and say nothing about whether its work finished. "Closed" is the accurate label, and the run's outcome comes from its end event, `workflow_run.status_ended`.